**Q: Honestly, the part of Claude Code plugins that makes me nervous is that they can fire off shell commands around tool calls. As an admin, can I narrow down where those come from?**

You're describing hooks: shell commands that Claude Code runs at points in its lifecycle, such as before or after a tool call. With managed settings, an administrator can limit hooks to two origins, namely hooks from managed settings and hooks from plugins the organization has force-enabled. Hooks from any other plugin fall outside that limit.

Keep in mind that this control is about hooks. Plugins have other ways to run code, including monitors, mods, stdio MCP servers and executables in `bin/`, so reviewing plugins is still worthwhile.